**Hearing about tool list and resource changes in MCP**

Two kinds of notification travel separately on Model Context Protocol (MCP) Streamable HTTP, revision 2026-07-28. Those tied to one request, like `notifications/progress` and `notifications/message`, arrive only on that request's response stream. Change notifications, such as `notifications/tools/list_changed` and `notifications/resources/updated`, need a Server-Sent Events stream that remains open and carries the ones the client opted in to. A client obtains that stream as the response to a `subscriptions/listen` request.